Sofia's vulnerability backlog grows in two ways. Engineers put off fixes because they must rebuild the context from a short ticket, and when a fix does ship, nobody remembers to close the ticket. She spends Monday mornings asking people whether items are done.

Claude Security, in beta for users on Claude Enterprise plans, handles both ends. From a finding, which is a reported vulnerability, an engineer can move into a Claude Code session to generate a targeted fix. Patches are suggested for human review. Afterward, Claude Security checks open findings against the code that changed and marks them fixed when the fix lands, which replaces Sofia's Monday round of questions. Each Claude Security user needs a seat that includes Claude Code.